A statistician hurrying between meetings mistypes the code that her department's server asks for. Claude Desktop shows `Password or code not accepted`, and she starts thinking about deleting the connection and building it again from scratch.

The fix is much smaller. In Claude Desktop, `Password or code not accepted` and `Sign in to <host> again`, where `<host>` is the machine's name, both mean that the remote machine refused the SSH login. The step for either message is to sign in again.

If the machine still refuses her after a fresh attempt, the matter goes to the machine's administrator. She sends them her username, the output of `ssh -v` run in a terminal on her computer, and the fingerprint of any key that she signs in with.